**root-cause-capa: the closing approval gate**

In the root-cause-capa skill of Anthropic's Claude for Manufacturing plugin, nothing customer-facing leaves until the quality owner has reviewed and approved the redaction diff, the list of changes between the internal 8D report and the customer version. The skill identifies this step as Chain 2's closing approval gate. The redacted pack is a draft, produced in the customer's controlled template and handed to a person. The skill does not send it.